A librarian who codes on the side has stored the pieces of a branch procedures guide and converted a colleague's question into numbers. She wants the two best-matching passages, plus a quick preview to judge them.

That is step 5 of the retrieval-augmented generation (RAG) implementation in the Claude Academy course "Building with the Claude API": searching the vector store. In the course's Python code, `store` is a `VectorIndex` holding chunks and their embeddings (numeric representations of text), and `user_embedding` is the embedded question:

```python
results = store.search(user_embedding, 2)

for doc, distance in results:
    print(distance, "\n", doc["content"][0:200], "\n")
```

The call returns the two most relevant chunks with their cosine distances. Each result unpacks into a document and a distance, and the loop prints the distance followed by the chunk's first 200 characters. Lower distances mean higher similarity.